An agent in Claude Managed Agents that moves to Claude Fable 5.2 or Claude Mythos 5.2 must stop asking for fast mode. So must any request bound for a platform or hosting option where fast mode isn't listed for the destination model. Messages API requests can use fast mode on both models where it is listed, and on the Claude API the fast mode price for Claude Mythos 5.2 matches the one for Claude Fable 5.2. In the two excluded cases, the setting to delete is `speed: "fast"`.